A linked cloud account on Claude Platform is an AWS account, Google Cloud project, or Azure subscription that an organization has proved it administers. The link lets the organization's Anthropic programs apply in that account. The Cyber Verification Program, one of the programs that give approved organizations more access, shows why the link is needed: when an approved security team calls Claude from an AWS account, Anthropic can't tell whose account it is without that proof.